**Launch day traffic spike: is staying under my rate limit enough?**

*Claude Models on Google Cloud (Anthropic managed). Usage is tiny today, and we expect a huge jump next week. Do I just raise a Google quota?*

No, Anthropic is the party that manages rate limits for Claude Models on Google Cloud (Anthropic managed), even though Google Cloud handles access and billing. A second constraint also matters for a launch: ramp limits. These cap how fast your Anthropic organization's token usage on a model can grow. So your plan has two things to account for, the rate limits themselves and the speed at which your usage of each model climbs. Requests for higher rate limits start from the **Rate limits** page in the Claude Console.